Claude syncs four kinds of data across all of a user's devices: conversations, projects, memory, and preferences. The sync covers phone, desktop, and the web, and it applies when the user is signed in. Claude Cowork has an exception to this behavior, since its local sessions stay on-device.